A teammate swapped in a different organization ID, and now Terraform refuses to continue for the bucket behind a gardening-advice chatbot built on Claude. The developer on call considers forcing the change through.

Forcing it would cut the connection. In the Terraform setup file for an Enterprise Frontier Safeguards (EFS) customer-held bucket on Claude Platform, every role name contains 20 characters computed from `organization_id`, `user_profile_id` and `bucket_name`. A change to either ID stops the apply with an explanation. Overriding that replaces the roles, and once "Test setup" has passed, Anthropic can then no longer reach the bucket.

The fix is to restore the original values and region. On a repeat apply only `review_expiry_days` may differ, plus `transcripts_expiry_days` when Anthropic gives another number. Beyond that, the bucket configuration, bucket policy, key policy, roles and role policies stay unedited.